**Answers for closed calls in Managed Agents async tools**

An answer for a closed call has no effect on that call in a Claude Managed Agents session (beta) with async tools. A closed call is one for which the server already wrote a result with `is_error` set to `true`, for example because it ended the script that made the call. The thread's status can still change after such an answer: it can go `running` and then go idle again.